**Row 12: `null` in inline tables**

Row 12 of the run1-toml difference report (Anthropic's code-migration-kit-with-claude-code, porting toml 0.10.2's encoder to TypeScript) ruled "rulebook right" on null entries in inline tables.

```
Python original:           k = "None"
Translation A (rulebook):  k = "null"
```

Translation A kept the entry with different text. In Translation B, the scratch baseline, `dumpInlineTable` silently dropped null and undefined entries, although its documentation claimed to mirror Python. Python skips None only in the scalar branch of `dump_sections`. Both translations share the `"null"` versus `"None"` text divergence, and the report recommended declaring it accepted in Amendment 7.